A mobile developer at a fitness-app startup installed Claude Code months ago and has not touched the installation since. The company now routes its Claude usage through AWS, and he is preparing his laptop to work with Claude in Amazon Bedrock, the AWS-managed service that serves Claude through the Messages API on the `bedrock-mantle` endpoint.

His old installation should be brought up to date. With Claude in Amazon Bedrock, Claude Code should be on its latest version, and one command performs the upgrade:

```bash
claude update
```

The same line belongs in the team's onboarding checklist for anyone who pairs Claude Code with Bedrock. Separately, the AWS account needs Amazon Bedrock model access enabled for the Claude models the team intends to use.